While debugging an agent run, Marcus queried his Claude Code traces for one attribute and got prompts in some rows and tool results in others. He assumed his collector was mixing up records.

The collector is fine. In Claude Code's OpenTelemetry traces (beta), `new_context` means something different on each span:

| Span | Holds | Gate |
| - | - | - |
| `claude_code.interaction` | The user prompt | `OTEL_LOG_USER_PROMPTS` |
| `claude_code.llm_request` | New user messages and tool results sent with the request | `OTEL_LOG_USER_PROMPTS` |
| `claude_code.tool` | The tool call's result | `OTEL_LOG_TOOL_CONTENT` |

On the tool span it is absent for `REPL` and `Poll`, the tools that run Code Mode code and return its output. Marcus should filter by span name.

The attribute requires detailed beta tracing (`ENABLE_BETA_TRACING_DETAILED=1` and `BETA_TRACING_ENDPOINT`, with allowlisting for interactive CLI sessions), a debugging-only mode. It is outside the stable schema and is truncated at 60 KB by default.